**We're retiring an old Claude Managed Agents environment and memory store, but several long sessions are still using them. Will archiving kill those sessions?**

Existing sessions continue. What changes is that new Claude Managed Agents sessions can't reference an archived agent, environment or memory store, so any code that still creates sessions against the old resources has to move to their replacements.

The memory store needs more care. Archiving it blocks writes, so your long sessions will keep running but their writes won't reach the archived store. If you want what they write to be saved there, wait until they finish before archiving it. Archiving is permanent and there is no unarchive, so you can't restore the store afterward.